**How do I fetch, change or drop one particular member of a workspace, given their user ID?**

In the Anthropic Python SDK, the beta resource `client.beta.organization.workspaces.members` has three methods for a single member, all on the path /v1/organizations/workspaces/{workspace_id}/members/{user_id}. `retrieve(user_id, *, workspace_id)` sends GET, `update(user_id, *, workspace_id, **params)` sends POST, and `remove(user_id, *, workspace_id)` sends DELETE. The first two return a `BetaWorkspaceMember`, and `remove` returns a `MemberRemoveResponse`. Pass the user ID positionally and the workspace ID by keyword.

```python
member = client.beta.organization.workspaces.members.retrieve(
    user_id, workspace_id=workspace_id
)
client.beta.organization.workspaces.members.remove(
    user_id, workspace_id=workspace_id
)
```